Luis maintains a quiz script from 2024 that calls a Claude 3-era model through the Claude API. It needs a very short reply, but he gets paragraphs and trims them afterward with string slicing.

Two techniques applied to that situation, according to a reference answer in the July 2024 Claude Cookbook guide to retrieval augmented generation (RAG), written for Claude 3-era models. The first was pre-filling: supplying part of Claude's response as an `assistant` message in the messages list, which guided how Claude responded. The second was the `max_tokens` parameter, which limits the length of the output and so produces short responses.

In Luis's script, that means writing the opening words of the answer into an `assistant` message and setting `max_tokens` low. The pre-filling guidance dates from July 2024 and described the models of that period.